After a Claude Enterprise organization removes a Plugin's installation setting through the Plugins API, the 200 response carries no ID of its own for the deleted setting. It identifies what was removed with `plugin_id` and `target`, where `target` is a `PluginInstallationTarget` such as `{"type": "organization"}`. The `type` field always reads `plugin_installation_setting_deleted`. This confirmation from the Remove Plugin Installation Setting endpoint is called a `DeletedPluginInstallationSetting` object.